`tool_result` blocks are the proper home for outside data in a Claude Messages API conversation, and mid-conversation system messages are not. A mid-conversation system message is a `role: "system"` entry inside `messages`, available on select models. On every model that supports the feature, Claude treats system content as operator instructions and follows it. Copying raw tool output, retrieved documents or web content straight into such a message hands that text operator-level authority. Keep the data in `tool_result` blocks and continue applying mitigations against jailbreaks and prompt injections.